The FEHA row in the California plausibility bands of Anthropic's legal-clinic plugin covers the right-to-sue lawsuit. It gives a typical range of about 1 year from the right-to-sue (RTS) notice from CRD and cites Gov. Code § 12965. The row warns that older accrual rules may apply pre-amendment. Like every band in the file, it is a rough window for flagging implausible student-entered dates, not a computed deadline.